The invoice-chase skill in Anthropic's Small Business plugin limits who can receive a payment reminder. Claude is told not to draft one for anyone who does not appear in an accounts-receivable (AR) report, the listing of what customers owe the business. The rule reads: "No reminder to anyone not in an AR report. Never from memory".